Minutes, not hours, is the time that screening a deal should take when Claude triages inbound private equity materials such as teasers, broker materials and CIMs (confidential information memorandums). The instruction stresses that speed matters at this stage, where the question may be whether to take a first call. It appears in the deal-screening skill, part of the private-equity vertical plugin in Anthropic's GitHub repository anthropics/financial-services.